To query funnels, retention, or event segmentation over Amplitude's Dashboard REST API, Claude Tag needs credentials and also knowledge of how the API is called. The knowledge comes from a plugin covering Amplitude, which an admin adds on the **Skills and plugins** tab. The credentials, a project API key and a secret key, come from the Amplitude connector's API key route, labeled **Paste an API key**, which supports both of Amplitude's data centers, US and EU.